`commands/launch-swarm.md` in the multi-agent-swarm Claude Code plugin creates each agent's settings file during swarm launch. It writes a heredoc to `$WORKTREE_PATH/.claude/multi-agent-swarm.local.md`, starting with `pr_number: TBD` and `enabled: true`. Once the pull request has been created, the PR number is replaced by running `sed` into `temp.md` and moving that file over the original:

```bash
sed "s/^pr_number: .*/pr_number: $PR_NUM/" \
  ".claude/multi-agent-swarm.local.md" > temp.md
mv temp.md ".claude/multi-agent-swarm.local.md"
```